**We fixed a 400 by moving Claude's summary block to the top and leaving the old turns below it. The error is gone, so are we done?**

You've traded a loud failure for a quiet one. In on-demand compaction (Claude API beta, header `compact-2026-09-04`), the returned `compaction` block replaces the messages it summarizes, and leftovers behave according to where they sit:

- In front of the block, they return a 400 error, `compaction_block_misplaced`.
- After the block, they can pass with no error, and the API sends them to Claude again.

The second case has an extra cost on models with preserved thinking: it invalidates the thinking inside those leftover messages and the thinking after them. Remove exactly the messages that the compaction request carried, and keep only the turns taken since.